A C# tool that writes handling notes for a fireworks display company makes non-streaming Claude calls. Its developer lines up three backup models for declined requests and asks what happens if the first backup fails outright.

He is using `BetaRefusalFallbackHandler`, the C# SDK's client-side refusal fallback middleware, in beta. The state is created and applied like this:

```csharp
var state = BetaFallbackState.Create();
using (state.Use())
{
    // beta-namespace Create a Message call
}
```

When a non-streaming retry errors, C# moves on to the next entry, and the last entry's error is the one raised. A 400 error adds a step in one case. If the retry carried the refusal's credit token and its entry sets fields other than `model`, the handler first resends it once without the token.